Twenty seconds for each try and five minutes for everything is a budget that the Anthropic Go SDK expresses with two settings on one Messages call. The five-minute figure must include retries, so it goes on the context, whose clock keeps running when the SDK retries. The twenty-second figure applies to every attempt individually. The first is built with `context.WithTimeout` and the second is passed as `option.WithRequestTimeout`, with `params` standing for an `anthropic.MessageNewParams` value:

```go
ctx, cancel := context.WithTimeout(context.Background(), 5*time.Minute)
defer cancel()
message, err := client.Messages.New(ctx, params,
	option.WithRequestTimeout(20*time.Second),
)
```